**Turning on caching won't raise my Claude API bill, so I can ship it without rerunning my evals, right?**

No. When a latency change on the Claude API "adds no cost", that tells you about dollars and nothing about answers. A change that costs no extra money can still alter what the model returns, so it isn't automatically free or safe. This applies to caching, streaming and limits as much as to anything else, because every workload differs.

Call the change a win only after two things are true on your workload: your project's eval (its quality test suite) shows quality held, and a measurement shows the wait fell. If you have no eval, treat the change as a proposal and label any timing "quality not checked".